Software engineering teams that receive large amounts of AI-generated code need to understand it, validate it and trust it before it can become production-ready software. The Claude Marketplace lists a product aimed at that need: CodeRabbit, a code review platform powered by Claude, which its listing presents as a collaborative AI platform built for such teams working at scale.